**Questions and answers: who gets paged under oncall-kit**

The oncall-setup skill in Anthropic's oncall-kit repository builds a routing tree, which maps failure classes to the owners Claude contacts. These answers cover how humans control it.

*Can Claude settle a routing disagreement quietly?*
No. Resolving a conflict silently is forbidden. The gate post that closes Phase 1 (Mine) must open with a verifiable header containing a line that reads exactly "Routing conflicts: none" or "Routing conflicts: [list]". The same header reports the mined incident-ID count, which must match the `lessons.md` entry count and include zero holdout or excluded IDs, and it shows one sample correlation row with its provenance tag.

*Why is every handle listed on a separate line at that gate?*
Each routing-tree handle and each correlation-row action target, covering anyone who could be @-mentioned or paged, is confirmed individually. The skill gives the reason: these are the rows "a poisoned or mistaken mining pass would weaponize".

*Where do flagged conflicts get resolved?*
They are resolved in Phase 2 (Interview), in the escalation owners block. Claude works through every conflict with the team and collects the real group handles, routing to groups instead of individuals.

*What if one person handled most past incidents?*
Phase 1 flags that as a bus-factor finding. In the Interview, Claude raises it as a resilience question, and the team decides whether the tree should spread load differently than history did.

*What happens when the escalation itself goes unacknowledged?*
The team must pick a terminal step so the ladder ends somewhere deliberate. The options are a repeat-page through the pager's escalation policy, a wider channel post, or an explicitly accepted "unattended until morning" posture.